In a poker training app on Claude Opus 5.6, the system prompt holds Claude's hidden cards and forbids revealing them. The developer is writing his own recap prompt so that long sessions retain betting history.

A custom `instructions` string in threshold compaction (beta Claude Messages API, header `compact-2026-01-12`) fully replaces the default prompt. On Claude Opus 5.6 and Claude Sonnet 5.6, that default handles protected values in three ways, which the custom prompt should repeat: omit values that the system prompt or system messages say not to reveal, keep the rule protecting each value, and let the summary include what the user shared.

```json
{
  "type": "compact_20260112",
  "instructions": "Record the betting history. Leave out values that system messages say not to reveal, but keep each rule protecting them. You may include what the user shared."
}
```

A confidential value can still end up in the summary, so players should never see it.